A newsroom puts a gateway in front of its publishing system, and that gateway can write rules only against a token's subject. One rule denies a research agent the right to publish. The usual advice for self-hosted Claude Managed Agents is to match agent tokens on `agent_id`, but this gateway can't do that.

When a rule has to use the `sub` claim, an upgrade from 0.17.0 or earlier calls for matching two forms: the value the rule matches today and the new format. In the new release, `sub` ends like this:

```
/issuers/<tenant>/agent/<agent-id>
```

The `<tenant>` part is normally `default`. The developer keeps the current value in the rule and adds a match for that ending with the research agent's ID. A deny rule left on the old format alone silently stops applying after the upgrade.